**Troubleshooting: Claude Opus 5 writes tool calls as text or shows XML tags**

**Symptoms.** The visible reply from Claude Opus 5 contains what looks like a tool call, yet no tool ran. Alternatively, `<thinking>` tags or other internal XML tags show up in text meant for the user.

**Cause.** Both artifacts can occasionally appear when thinking, the model's reasoning before it answers, has been disabled. In the first case, the model puts the call in its user-facing text where a structured `tool_use` block should have been emitted. The turn finishes normally, and the call is never executed. In an agentic loop the stray text remains in the conversation history, so subsequent turns are affected too. Tool-heavy workloads such as search see this most.

**Preferred fix.** Leave thinking enabled and reduce token cost by lowering the effort level. For most tasks, Claude Opus 5 with thinking on at `low` effort does better than with thinking off at similar cost.

**If thinking has to stay off.**

- Look through the system prompt for any rule telling the model not to think or not to reason, and delete it, because such rules make tag leakage worse.
- Avoid mentioning thinking tags by name. A general rule about internal tags is more effective.
- Add this single instruction, which addresses both artifacts:

```text
When you use a tool, you may say a brief sentence first. If no tool can express what the user asked for, say so instead of guessing. Do not include internal or system XML tags in your response.
```